**Q: First week on a project that runs in Microsoft Foundry. I want to write my own agent loop around Claude. Do I have the Messages API to work with here?**

Yes. The Messages API gives direct model prompting access and is best suited to custom agent loops and fine-grained control, and Microsoft Foundry is one of the platforms that support it. Foundry shares a single support entry, "Available" for "All models", with the Claude API, the AWS platforms (Amazon Bedrock, Amazon Bedrock (bedrock-runtime), and Claude Platform on AWS), and both the Anthropic managed and Google managed versions of Claude Models on Google Cloud.